Links inside a live artifact in Cowork began asking for confirmation before opening in the browser as of Claude Desktop v1.26832.0 (2026-08-06). A user could stop the question for a given site by choosing "Don't ask again". The release also let Cowork users flag a scheduled task's latest run as unread from the sidebar, using Mark as unread in the task's new ⋮ menu.